**Preventing local project threads from overwriting each other**

Threads in a Claude Code project run in parallel, and on your own computer that carries a hazard. If two of them share a folder at the same moment, one can overwrite what the other changed. For a folder that's a git repository, you can put the new thread in a worktree of its own. Do this when Claude shows the **Allow Claude to work in a folder on your computer** card: open the folder's options and switch on **Worktree**. Projects are a public beta feature.